The alts-brief skill in Anthropic's Claude for Financial Advisors plugin draws a household's alternative-investments book from three alts platforms: iCapital, Addepar and CAIS. It pulls positions, net asset value (NAV) vs. commitment, called and unfunded amounts, contributions, distributions, subscriptions, redemptions and lockups, along with the platform's own performance figures IRR, TVPI, DPI and RVPI. Next to this it sets the liquid book and the investment policy statement (IPS) target, taken from the portfolio platform, which is Orion Connect, Addepar or Envestnet.